When a user wants to change the releases (milestones) in a TestDino project rather than view them, Claude needs one of the two tools meant for changes. Creating a sprint or iteration release is one such request, and updating a release's dates or status is another. The TestDino plugin's `testdino-releases` skill directs Claude to handle release changes of this kind with `create_release` or `update_release`, while `list_releases` and `get_release` are used for lookup and details.